**Q: Building a request validator for our Claude Opus 4.5 wrapper. What should it flag when a call includes a prefill?**

Three conditions matter for a prefill (your own `assistant` message placed last in `messages`) on Claude 4.5 and earlier models in the Messages API:

- **Trailing whitespace:** a prefill that ends with whitespace gets a 400 error.
- **Structured outputs:** a request that also sets `output_config.format` gets a 400 error.
- **Extended thinking:** a request that also sets `thinking.type` to `enabled` gets no error. The API treats thinking as off, and the response has no `thinking` block.

The third case is the one that your validator most needs to catch, because nothing fails visibly. For the first two, log the error's `message`, which states the cause.